**Three formats compared: Code with Claude: Extended San Francisco (May 7, 2026)**

Anthropic said of its two San Francisco events, "Code with Claude is where you hear what's new. Extended is where you see it in the wild." The Extended event on May 7, 2026 offered three formats: a Founder stage, a Builder stage and workshops.

| Format | Anthropic's premise or description | Billed content |
|---|---|---|
| Founder stage | When anyone can build, the founder's edge is knowing what to build and sticking with it. | Founders and technical leaders from startups built on Claude would walk through the bets they made, the road from prototype to first revenue, and their judgement calls. |
| Builder stage | Shipping real software no longer takes a CS degree or an engineering team, only a problem you understand and the will to solve it. | The stage would show working demos, real code and the techniques behind each. |
| Workshops | These were the same hands-on sessions Anthropic uses to train its own technical staff, adapted for attendees. | Attendees would ship a first managed agent, give it memory, write evals (evaluations) that move the score, compose multi-agent systems, and test it all in a live agent battle. |

The formats differed in their subject. The Founder stage dealt with decisions about what to build, the Builder stage with how working software was made, and the workshops with building agents by hand.